**I spotted `system_char_delta` while dumping the JSON my Claude Code status line receives. I assume that's how many tokens the system prompt changed by?**

Close, but the unit is characters, not tokens. `system_char_delta` is the change in the system prompt's length, in characters. It belongs to `prompt_cache.last_miss_cause`, the object that reports the likely cause of the most recent prompt cache miss, and it's added when the cause is `system_prompt_changed`. Since it accompanies that cause, read it with a fallback. The object is available from Claude Code v2.1.260. In a Bash status line script:

```bash
input=$(cat)
DELTA=$(echo "$input" | jq -r '.prompt_cache.last_miss_cause.system_char_delta // empty')
echo "$DELTA"
```